**Claude's response has my tool call plus an unanswered `server_tool_use` block. Should I send a result for both?**

Answer only your own. In this mixed Claude Messages API `tool_use` response, the server tool is waiting for the API to run it, while client tools are the ones your code runs. Build the follow-up in three steps:

1. Keep the earlier messages and add the response's `content` unchanged as an `assistant` message.
2. Add a user message holding only `tool_result` blocks, one per client `tool_use` block. The waiting call gets none.
3. Send the same `tools` array, so that the waiting server tool is still defined.

```json
{
  "role": "user",
  "content": [
    {
      "type": "tool_result",
      "tool_use_id": "toolu_01PjgRJLbXrXEMZwDNYLnBqk",
      "content": "Linux demo-host 6.8.0-52-generic x86_64 GNU/Linux"
    }
  ]
}
```

Requests that enable Resumable Messages (beta) follow that feature's steps instead.